# Walkthrough: a first Helm install of an MCP tunnel fails with no setup token

Suppose a team installs the Claude Enterprise MCP tunnel chart as `mcp-tunnel`, and setup fails because the setup token is missing. (Research preview tunnels need release 3.0.0 or later for these steps.) The repair has four ordered steps: get, store, run, revoke.

**Get.** An Owner creates a setup token for this tunnel.

**Store.** This step is Helm-only, because Docker Compose prompts for the token. Had an old Secret contained the wrong credential, the team would first write down which one.

```bash
kubectl -n mcp-tunnel delete secret tunnel-setup --ignore-not-found
(
  printf 'Setup token: '; read -rs TOKEN; echo
  [ -n "$TOKEN" ] && printf %s "$TOKEN" |
    kubectl -n mcp-tunnel create secret generic tunnel-setup \
      --from-file=setup-token=/dev/stdin
)
```

The confirmation is `secret/tunnel-setup created`.

**Run.** `helm history mcp-tunnel -n mcp-tunnel` lists a failed revision 1 and nothing else. That is the one situation that calls for `helm uninstall mcp-tunnel -n mcp-tunnel`, which leaves the `mcp-tunnel` Secret in place, followed by a fresh chart install. A failed upgrade is handled differently: the release stays installed and the same `helm upgrade` is repeated. If the replacement token failed exactly as before, the team would contact its Anthropic account team.

**Revoke.** Setup passes, so the team first completes the install that setup interrupted, then has the token revoked and deletes `tunnel-setup`.

Next comes a check of the tunnel's certificate authorities (CAs). When setup added a CA, or the procedure continues on to serving a new certificate, that check waits until the certificate is served; otherwise it happens immediately. Finally, because setup didn't interrupt a CA replacement here, the team checks whether to switch to a CA that setup added.